**Identical output counts on several messages**

A developer logging per-step usage with the Claude Agent SDK may see several assistant messages in a row report the same output count, and that count does not reflect what Claude wrote. The cause is timing: the usage attached to those messages is what the API had reported at `message_start`, before the response was generated. When one API response becomes multiple assistant messages, Claude Code gives each of them that early figure. The field involved is the assistant message's `output_tokens`, which should be treated as a placeholder in both TypeScript and Python.